**`forceLoginOrgUUID` and skipping the approval dialog in Claude Code**

`forceLoginOrgUUID`, set in a machine's MDM policy or managed settings file, helps decide whether Claude Code v2.1.315 or later applies server-managed settings (organization policy delivered from Anthropic's servers) without its security approval dialog. In an interactive session that can show the dialog, the skip needs every condition: the key is unset or includes the login's organization; the settings come from `api.anthropic.com` with a Team or Enterprise claude.ai login saved by `/login` or `claude auth login`; and, from v2.1.337 when `forceLoginOrgUUID` is absent, `allowedAdminConsoleOrgUUIDs` is unset or includes that organization.